On a whiteboard at a locker-rental company, someone has sketched the reply that the app's server should send: an outcome, a message, any problems, and a request identifier. A Python developer now has to turn the sketch into something that Claude will fill in.

Structured outputs on Claude Platform make Claude's response follow a JSON schema, and four Pydantic classes describe this one completely:

```python
from pydantic import BaseModel

class Payload(BaseModel):
    message: str

class APIError(BaseModel):
    code: str
    detail: str

class Metadata(BaseModel):
    request_id: str

class APIResponse(BaseModel):
    status: str
    data: Payload
    errors: list[APIError] | None = None
    metadata: Metadata
```

`status` holds the outcome, `data.message` the message and `metadata.request_id` the identifier. Each problem is an `APIError` with a `code` and a `detail`. The developer passes `APIResponse` as `output_format` to the Python SDK's `client.messages.parse`, using a supported model such as `claude-opus-5-6`.